**Q: I'm new to the ai-governance-legal plugin from claude-for-legal. I assume matter workspaces aren't active until somebody enables them. Is that correct?**

Yes. Matter workspaces, which separate one client's or engagement's context from the others, are off by default in this Anthropic plugin. In-house users run at practice level only, meaning the plugin works from the shared practice profile and not from a particular matter. There are two ways for workspaces to turn on. One is the cold-start interview, the plugin's first-run setup, which enables them for private-practice users. The other is editing the `## Matter workspaces` section of the practice-level CLAUDE.md, the file that holds the practice profile.